Claude for PowerPoint can be deployed by organization admins through the Microsoft 365 Admin Center:

1. Go to Settings, Org Settings, User owned apps and services, and turn on "Let users access the Office Store".
2. Go to Settings, Integrated apps, Add-ins.
3. Search for "Claude for Microsoft 365" in Microsoft AppSource.
4. Assign the add-in to the organization or to specific users or groups.

Deployment fails if the admin role is activated through Microsoft Entra Privileged Identity Management (PIM), so use an account with the role permanently active.